Is the active Python environment really on the new SDK, with its HTTP dependency available? After `anthropic` Python SDK 1.x is installed, a single shell line answers both parts. It loads the SDK together with `httpx2`, the `httpx` fork that 1.x relies on for HTTP, and then displays the installed release by printing `anthropic.__version__`.

```bash
python -c "import anthropic, httpx2; print(anthropic.__version__)"
```